Freeing memory or adding swap space is what a Claude Code install on Linux needs when it stops with the single word `Killed`. Simply running the installer again is the response to `Raw mode is not supported` during install. In one case the exit code decides which cause to address, namely when the message reads `Installation was killed before it could finish`.